Where does the comparison result show up when a Claude API response arrives as a stream of events rather than as a single message? Developers who opted in to cache diagnostics, by sending the `diagnostics` object with the previous response's `id`, do not have to assemble the result from several events. One event carries the complete `diagnostics` field, which is where any divergence from the previous request is described. Code that handles the stream should look for it on `message_start`.